The Query Routing Playbook, a reference file of the `zoom-general` skill in the partner-built Zoom plugin for Claude, ends its sequencing steps with a limit on size. Its fifth step reads: "Keep the chain minimal; do not add extra skills without explicit need." The chain is the ordered set of plugin skills, such as `zoom-oauth` or `zoom-webhooks`, that Claude selects to handle a developer's query. A skill enters that set only when there is an explicit need for it.